# Worked Example: Writing Up One Pull Request with project-artifact

Suppose a status page built with Anthropic's project-artifact plugin lists PR 1.0 in its Workstreams table, and the PR deserves more than a row. The plugin's skill supplies an HTML fragment to paste under the table.

Claude first collects the material. `gh pr view <n> --json body` returns the PR description, which provides the account of what landed and how it was verified. If a commit table will be shown, `git log --oneline <base>..<branch>` provides the commits.

Then Claude fills in the fragment:

```html
<hr>
<h2>PR 1.0 — <a href="#">#NNNNN</a> · short title <span class="pill now">in review</span></h2>
<h3>What landed</h3>
<table><tr><th style="width:140px">Area</th><th></th></tr><tr><td>CLI</td><td>...</td></tr></table>
<h3>Verification</h3>
<p>How this PR was verified — tests, adversarial workflow, a manual run against a real build, a gating check.</p>
<details><summary>Confirmed findings (fixed in this PR)</summary>
<table><tr><th>#</th><th>Bug</th><th>Fix</th></tr><tr><td>1</td><td>...</td><td>...</td></tr></table></details>
<h3>Commits</h3>
<p class="meta">Top-down: feat → hardening rounds → polish → gating → lint.</p>
<table><tr><th style="width:110px">SHA</th><th></th></tr><tr><td><code>abc1234567</code></td><td><b>feat(...):</b> ...</td></tr></table>
<h3>Files</h3>
<pre><code>path/to/file.go   — what it does</code></pre>
```

The span in the heading is a status pill, styled by the `.pill.*` classes in the page template's CSS. This PR is under review, so its label is `in review` and its class is `now`. The labels `merged`, `tested ✓` and `verified ✓` take the class `done`. Confirmed findings sit in a collapsible `<details>` element that pairs each bug with its fix.

One precaution applies to text taken from GitHub. The skill regards any value derived from a PR title or branch name as untrusted markup, so such values are entity-encoded in visible cells. Where they are stored in the page's `artifact-state` JSON, the block that the next refresh reads, `<` is written as `\u003c`.